An AWS account administrator renamed an IAM user last quarter. Now he is matching Bedrock agent memory containers to their creators, and one store lists an ARN that matches none of his current users.

The explanation lies in `created_by.iam_user_actor`, part of the read-only `created_by` attribute on the `anthropic_beta_bedrock_memory_store` resource of the Anthropic Terraform provider. `created_by` describes the caller that created the memory store, and `iam_user_actor` has two string fields. `arn` is the IAM user's ARN at the time of the request. `iam_user_id` is the IAM user's unique ID.

Renaming an IAM user changes its ARN and not its ID. The store was created before the rename, so `arn` holds the earlier ARN while `iam_user_id` still identifies the same user. He should match on `iam_user_id`, which survives the rename.